After each match day, a sports-analytics site has Claude Managed Agents write recaps on a schedule. Editors ask for two things: a way to follow the job while it works, and a readable reason when it never gets going.

The job is a scheduled deployment, and two webhooks report how each scheduled run was launched. `deployment_run.succeeded` means that the run created its session; it does not say that the recap is written. To follow the work, fetch the deployment run identified by `data.deployment_run_id`, read its `session_id`, and subscribe to that session's events.

`deployment_run.failed` means that no session was created, so there is no session to inspect. The explanation is on the deployment run itself: fetch it and show the editors `error.type` and `error.message`. Both fetches are needed because webhook payloads contain only the event type and resource IDs. Manual runs emit neither event.